**`compact-2026-09-04` on a request that uses a message thread**

`compact-2026-09-04` is a beta header that goes with a `compaction` block. If a Claude Messages API request sends that block with that header and also includes `thread`, the API answers with a 400. The `thread` field is part of message threads (beta, header `message-threads-2026-08-12`), which keep a conversation on the server and don't support compaction. To reduce such a conversation, produce the summary in your own code and put it in an ordinary message, not a `compaction` block. Send it in a new request with `"thread": {"type": "create"}`, `system` and `tools`.